**Q: Do I have to name Illustrative Mathematics in my latest message for the `k12-lesson-plan-creation` skill to plan around it? I assumed only the current prompt counts.**

No. The skill's math reference, part of Anthropic's k12-teacher-skills repository, tells Claude to look for signs of IM (Illustrative Mathematics) anywhere in the conversation, not just in the current prompt. An explicit name works: "IM", "Illustrative Mathematics" or "IM 360". So does IM-specific terminology, including MLRs, cool-down, "Stronger and Clearer Each Time", or references to an IM unit or lesson. Context that makes IM use probable also counts. If any such signal is present, Claude is to treat the lesson as "IM-confirmed" and proceed. With no signal, the lesson is "not IM-confirmed". This check comes before Claude asks the teacher any questions.